Hunting through the AWS console, a junior admin at a stationery brand can't find any button that unlinks an old Amazon S3 bucket from Claude. The company's internal copy-editing tool stopped using the bucket a while ago.

The control is in the Claude Console. On Claude Platform, buckets used for Enterprise Frontier Safeguards (EFS, in beta) are listed under **Storage destinations** on the Data retention page. The admin opens the menu on the bucket's row and selects **Delete**, which can't be undone. If the Console refuses, its message gives the reason.

Before selecting it, he confirms that `slab/` and `media/` are empty and leaves Anthropic's access in place. The remaining work starts once the row has gone: he removes Anthropic's access, and after that he can delete the bucket itself.